How does a team confirm that swapping "don't nitpick" for a concrete reporting threshold raised recall or F1 score, the measure that combines precision and recall? For a code-review harness on Claude Opus 4.8, the gain is confirmed by trying the new wording, measuring, and adjusting it again. The material for that iteration is a subset of your evals or test cases.